`sandbox.filesystem.allowRead` is the list that makes hidden paths readable to commands running in Claude Code's Bash sandbox. In Claude Code v2.1.341 and later, most of the `~/.ssh` folder is hidden by default, so Git over SSH needs the SSH key file, along with any `~/.ssh/config` file, added to this list in `~/.claude/settings.json`. The entry is not limited to Git: any sandboxed command can then read the key. After adding it, review the `sandbox.credentials` and `sandbox.filesystem.denyRead` entries to confirm that the key file is readable.